Teams that call the Claude API from a TypeScript backend and a Python worker need to remember only one accessor for an error's category. In both SDKs, and in the Ruby and PHP SDKs as well, the API error type string (for example `"rate_limit_error"`) is a property of the caught error, and that property is called `type`. The Java and Go SDKs use methods for the same value.

```typescript
if (err instanceof Anthropic.RateLimitError) {
  console.log(err.type);
}
```